**Q: Getting `403 Forbidden` from one endpoint with my Claude Enterprise Admin API key, though other calls work fine. How do I tell what's wrong?**

Read the error message. When an Admin API key is missing a scope (a permission) that the endpoint needs, the call fails with `403 Forbidden`, and the message lists the scopes that endpoint accepts. Compare that list with the scopes on your key.

An Enterprise Admin API key can't have scopes added after creation, so fixing a missing scope means replacing the key. Create a new one that includes the needed scope along with the others your program uses, switch the program to it, verify that calls succeed, and delete the old key.